# Design note: credentials and connections in Claude Code 2.1.341

A platform team that connects Claude Code to a gateway, MCP servers and claude.ai connectors has four behaviors to design around from version 2.1.341, released December 9, 2026.

**Short-lived gateway tokens.** Some gateways need a token that expires quickly. The release added the `customHeadersHelper` setting for them. It names a command that adds HTTP headers to model requests, so the team can supply the token through a command.

**MCP sign-in port.** Signing in to an MCP server uses a local port, and 2.1.341 changed how that port is picked. If a provider accepts only one port, the team should set it explicitly with `--callback-port` and not rely on the automatic choice.

**Session ownership in `claude -p`.** A change that was rolling out with this version makes `claude -p` stop before it continues a session belonging to another account or API key. Jobs that hand a session from one identity to another on purpose need one of two overrides:

- the `--allow-account-switch` flag
- `CLAUDE_CODE_DISABLE_ACCOUNT_DIALOG=1`

**Connectors that the organization limits.** For claude.ai connectors under an organization's limits, any tool that has no setting of its own began asking before every use. The team should list which connector tools lack an individual setting, because those are the ones that prompt each time.